**Q: I've been claiming monthly API credits on Claude Ultra. After upgrading to Team, I figured that link carries over and we can claim right away. Correct?**

It doesn't carry over. If you claimed monthly API credits on a Claude Max or Ultra plan, your Max/Ultra link ends when you upgrade to a Team plan. The team has its own credits, and two conditions govern claiming them. The person who claims must be a Team Owner or the Primary Owner, and the Team plan must have been active for seven days. Plan for that week-long wait after the upgrade, and make sure someone holding one of those two roles makes the claim.